**Code review: a launch script for the MCP Inspector in Docker**

A teammate committed this script for the MCP Inspector v2 container:

```bash
docker run -p 127.0.0.1:6274:6274 \
  -v inspector-data:/home/node/.mcp-inspector \
  -e MCP_INSPECTOR_SECRET_KEY=hunter2 \
  <inspector-image>
```

**The volume line has a side effect.** It preserves the server list, but it also makes the Inspector write secrets to `secrets.json` on the volume. Without a key that file would be plaintext, readable by root, by the host's `docker` group (equivalent to root), and by whoever obtains a backup, snapshot or copy. Supplying a key is therefore the right idea.

**The key is passed the wrong way.** With `-e MCP_INSPECTOR_SECRET_KEY=…`, anyone who can run `docker inspect` or `docker exec` sees it. It also sits in the Inspector's environment, readable through `/proc/<pid>/environ` by the same user or root, and in whatever file launches the container, such as this script, a shell profile, an `.env` file or a Compose file. Use a Docker or Compose secret with `MCP_INSPECTOR_SECRET_KEY_FILE` instead. Exposure then narrows to those who can read the key file, which still includes the Inspector's own user.

**`hunter2` is too weak.** The scrypt cost that stretches the key is kept low because derivation happens on each save, so anyone holding the file can guess a weak passphrase offline and quickly. Generate a high-entropy key.

**Store the key apart from the data.** Encryption only changes "the file leaked" into "the file and the key leaked", so a key in the same volume, backup or repository as `secrets.json` cancels it. It does not stop someone with root or the Inspector's own user. Where that is unacceptable, use a keychain or the memory store.